**`CLAUDE_CONFIG_DIR` in Claude Code**

`CLAUDE_CONFIG_DIR` is the variable that changes which directory Claude Code uses as its config directory. When it isn't set, the config directory is `~/.claude` in your home directory. The location matters for troubleshooting: Claude Code's full-disk login refresh error refers to the disk holding this directory, so with the variable set, the disk to clear is the one containing the directory you chose.